**I'm writing listeners for the email-agent demo in the Claude Agent SDK demos repo, and I keep going back and forth. Should Claude handle the whole email end to end, or should I be writing most of it?**

Split the work. The guiding principle for listeners in the email-agent demo (`anthropics/claude-agent-sdk-demos`) is to keep control flow in code and delegate intelligence to AI. A listener is a TypeScript file that responds to email events, and the complex logic belongs there: control flow and email operations such as adding labels or archiving. Nuanced decisions go to Claude subagents, which the listener spawns with `context.callAgent()`. Categorization, sentiment and extraction are the typical ones. For instance, a subagent determines an email's category, and your TypeScript applies the label with `context.addLabel()`.